Credential creation in a Claude Managed Agents vault (beta) does not test the secret. A vault is the set of credentials tied to one end user, and each one is kept as submitted, with validation deferred to session runtime. A mistyped or revoked token therefore shows up later, as an authentication error or a downstream error during the session. The error is emitted, but the session is not blocked by it and can carry on.